A C++ programmer at a podcast studio has a meeting number, a password and a token, and needs her server process to enter a Zoom call without signing in as a user.

The minimal raw-recording flow in the Zoom plugin's `meeting-sdk/linux` skill opens with this step. She builds a `JoinParam`, sets `userType` to `SDK_UT_WITHOUT_LOGIN`, and fills in `withoutloginuserJoin`. The `psw` field takes the meeting password, and `app_privilege_token` takes the OBF token.

```cpp
JoinParam join_param;
join_param.userType = SDK_UT_WITHOUT_LOGIN;
auto& params = join_param.param.withoutloginuserJoin;
params.meetingNumber = meeting_number;
params.userName = "Recording Bot";
params.psw = meeting_password.c_str();
params.app_privilege_token = obf_token.c_str();

SDKError join_err = meeting_service->Join(join_param);
if (join_err != SDKERR_SUCCESS) {
    throw std::runtime_error("join_failed");
}
```

`meeting_service->Join(join_param)` returns an `SDKError`. Comparing it with `SDKERR_SUCCESS` lets her stop with `join_failed` when the Zoom Meeting SDK for Linux reports anything else.